**What is needed to give Claude a token budget for an agent loop**

Telling Claude how many tokens a whole agentic loop has requires three things: the Messages API, a supported model, and a beta header. On the Claude API the supported models are Claude Fable 5.2, 5.1 and 5; Claude Mythos 5.2, 5.1, 5 and Mythos Preview; Claude Opus 5.6, 5.5, 5, 4.8 and 4.7; Claude Sonnet 5.6 and 5.5; and Claude Haiku 5.5. Other platforms support fewer of them. The feature is called task budgets, and its header is `task-budgets-2026-03-13`.